`AdditionalHeaders`, `.customizeRequest()`, `headers` and `.custom_headers()` are the MCP transport options that send credentials to a Model Context Protocol (MCP) server being wrapped as Claude Managed Agents (beta) custom tools. Each goes with an MCP SDK installed beside the Anthropic SDK:

| Language | MCP SDK | Credential option |
| --- | --- | --- |
| C# | `dotnet add package ModelContextProtocol` | `AdditionalHeaders` |
| Java | `com.anthropic:anthropic-java-mcp` | `.customizeRequest()` |
| PHP | `composer require mcp/sdk` | `headers` |
| Ruby | `bundle add mcp faraday event_stream_parser` | `headers` |
| Rust | `cargo add rmcp --features client,transport-streamable-http-client-reqwest` | `.custom_headers()` |